An infrastructure lead at a fintech company is trimming the model menu for developers who connect through the company's gateway. He intends to keep a single Opus model under an internal name, and the developers ask whether Auto mode will still have what it needs.

In Claude Desktop on 3P, Auto mode on a gateway has a requirement on `inferenceModels`, the key that lists the picker's models. Until its built-in check ends, it needs `claude-sonnet-5` in that list, or an Opus or older Sonnet entry tagged by tier. An entry's tier is set with the `anthropicFamilyTier` attribute.

He can keep `claude-sonnet-5` listed, or tag the Opus entry:

```json
[{"name": "internal-large", "anthropicFamilyTier": "opus"}]
```

The `name` must be the ID that the gateway's `/v1/models` endpoint returns; `internal-large` is his gateway's own name for the model.